**What does the watchdog in Product Tracking Skills do?**

The tracking watchdog is a background agent that comes with the Product Tracking Skills plugin in the Claude plugin marketplace, alongside the plugin's seven slash-command skills. It monitors your commits and automatically flags gaps in telemetry coverage. The purpose is to keep your analytics in sync with your product as the code changes. Its described role is monitoring and flagging. Updating the tracking plan for a feature that ships or changes is handled by a skill, /product-tracking-instrument-new-feature.